**Chatting with our cloud lead, we wondered: can Anthropic's maintenance role switch off versioning or rewrite the policy on our EFS bucket?**

It can look at those settings but cannot alter them. In the CloudFormation template for a customer-held S3 bucket with Enterprise Frontier Safeguards (EFS), the maintenance role's `ReadBucketConfiguration` statement holds only `Get` actions on the bucket:

```yaml
Action: ["s3:GetBucketLocation", "s3:GetBucketVersioning", "s3:GetLifecycleConfiguration", "s3:GetEncryptionConfiguration", "s3:GetBucketPublicAccessBlock", "s3:GetBucketOwnershipControls", "s3:GetBucketObjectLockConfiguration", "s3:GetBucketRequestPayment", "s3:GetReplicationConfiguration", "s3:GetMetricsConfiguration", "s3:GetInventoryConfiguration", "s3:GetBucketPolicy"]
```

These twelve actions let Anthropic read the bucket's location, versioning, lifecycle, encryption, public access block, ownership controls, Object Lock, request payment, replication, metrics and inventory configurations, along with the bucket policy. None of them changes a setting.